Lena, a data analyst, asks Claude Code to run a script that exports a cleaned spreadsheet. The export into her project directory succeeds. A second copy, aimed directly at her home folder, fails with an error, although she can save files there herself.

She had turned on Bash sandboxing, the Claude Code feature that applies operating system limits to Claude's shell commands. With it on, commands can by default write to two places: the folder she started Claude Code in, and a temporary folder that Claude Code creates. Writes anywhere else can fail, and a file placed directly in the home folder is a typical case.

The simplest fix is to have the script save its output under the folder where she launched Claude Code. If her work needs another location, sandbox setup lets her allow additional folders.